**`kubectl get job $server-migrate`**

This command reports the status of the database migration's Job for self-hosted Claude Managed Agents on Kubernetes, where `$server` holds the name of the server's Deployment:

```bash
kubectl -n cma-server get job $server-migrate
```

Run it after reading the logs whenever `helm upgrade` hangs or times out, and do so before retrying. The Job continues after Helm's timeout, and a new attempt restarts any index build that hasn't finished. A log with no problem in it suggests that a large database might only need more time, so let the Job finish and then run `helm upgrade` again.